**Testing a plugin as a whole from Claude Code**

If your custom skill ships inside a plugin, you can test the entire plugin and not only the single skill. You write eval cases, they get graded, and the results are set against a run in which the plugin is absent. This option sits alongside Anthropic's `skill-creator` skill, which tests a skill on prompts you agree on. The plugin-level test runs from the Claude Code command line:

```bash
claude plugin eval
```